**Claude Code says `Cannot open agents` and won't background my session. How do I get past it?**

That notice appears when you press `←` while the queue holds something that can't move to the background. Get that entry out, then press `←` again.

For a queued command or `!` shell command, either let it run when the turn ends, or take it back by pressing `Up` from the first line of the input box and then clear the box. A `!` shell command can't be taken back while anything else is queued, so in that case wait for it to run.

For a message that can't move, such as one with an IDE selection attached, wait until Claude has read it.